# How to update plugins and skills in Claude for Government

Plugins in Claude for Government hold at the version an administrator last uploaded, so every update is a new upload. Start the same way each time: in the admin portal go to **Settings > Config**, open the **Plugins** card and click **Add plugins**. What you upload next depends on how the content was first added.

**A single plugin package.** Upload the archive of the new version. Members who have the plugin get that version automatically.

**A skill added on its own.** Claude for Government holds such a skill in a plugin named after the `name` in its `SKILL.md`. Upload the changed file and leave that `name` as it was. The upload replaces the plugin holding the skill, and a new version is set for you.

**Plugins from a marketplace archive.** This is one archive that holds several plugins. Upload its new version with the same **Tag**; the preview fills the tag in from the marketplace's name. Check the preview with care. Any plugin under that tag that is missing from the new archive will be removed, unless you choose there to keep it.

No push step follows the upload. Claude Desktop syncs the organization's plugin list at startup and again periodically while it is running.